Three causes of a broken Google Cloud Storage bucket have fixes you can run yourself in Claude Platform's Enterprise Frontier Safeguards (EFS) beta: changed grants or settings, a deleted custom role, and a disabled key version. Everything else goes to your Anthropic account team. In the key case, check whether the version is scheduled for destruction, because that calls for `restore` as a first step. Then turn the version back on with `gcloud kms keys versions enable`.